Hana tests a browser app for remote guitar lessons. She files two tickets: the app never says whether her own camera actually came on, and the logs record nothing when the picture changes size.

Two events in the Zoom Video SDK for Web cover these cases. `video-capturing-change` reports the local video capture state, meaning the user's own video, as 'Started', 'Stopped' or 'Failed'. `video-dimension-change` reports a changed video size, with a payload of `width`, `height` and `type`. The Zoom plugin's event-handling guide logs both:

```javascript
client.on('video-capturing-change', (payload) => {
  const { state } = payload;
  // state: 'Started' | 'Stopped' | 'Failed'
  console.log('Video capture:', state);
});

client.on('video-dimension-change', (payload) => {
  const { width, height, type } = payload;
  console.log('Video dimension:', width, 'x', height, type);
});
```

The developer on Hana's team uses the first event for the camera ticket, watching for 'Failed', and the second for the size ticket.